A game developer started a coding session on his studio's huge repository, realized it was the wrong project, and faced a long checkout he had no wish to sit through. Later he was copying error text out of the terminal and pasting it into his message by hand.

Claude Desktop v1.17377.1 (2026-06-30) addressed both in the Code tab. While a session's worktree, its working checkout of the repository, was being set up, the app showed step-by-step progress and a Stop button. Clicking Stop cancelled a long checkout on a large repository.

The Terminal pane gained a right-click menu with Copy, Paste, and Attach selection as context. He selected the error lines, right-clicked, and chose Attach selection as context to give them to Claude.